Before letting her team try a new drafting tool, the head of people at a regional bank wants to know what document will come back and whether it holds more than the letter alone.

With the `/draft-offer` skill in Anthropic's HR plugin, from the `knowledge-work-plugins` repository, the output template is a Markdown document. It has a heading with the role and level filled in, followed by five sections:

```markdown
## Offer Letter Draft: [Role] — [Level]

### Compensation Package
### Terms
### Benefits Summary
### Offer Letter Text
### Notes for Hiring Manager
```

The first three set out pay, conditions and benefit highlights relevant to the candidate. Offer Letter Text holds the complete letter, which opens "Dear [Candidate Name],". The last section is addressed to the hiring manager. Her team produces the draft by running `/draft-offer` with the role and level.